# Code review: printing Claude's answer from the Claude Agent SDK (TypeScript)

A colleague submitted this script, which is meant to print only Claude's text reply.

```typescript
import { query } from '@anthropic-ai/claude-agent-sdk';

const q = query({
  prompt: 'Describe the files in this folder',
  options: { model: "fast" }
});

console.log(q);
```

**Comment 1: `q` is not the answer.** In the Claude Agent SDK, `query()` returns an async iterable of messages. Logging it does not read those messages. Consume it with `for await`.

**Comment 2: the `model` value.** The SDK's Hello World demo lists four values for this option: `"sonnet"`, `"opus"`, `"haiku"` and `"inherit"`. `"fast"` is not one of them, so please pick from that list.

**Comment 3: filter by type.** Once the loop exists, it will see more than Claude's reply. The Hello World demo names three message types. `system` covers system-level messages and prompts, `result` carries the results of tool execution, and `assistant` holds Claude's responses. Only the last one has the content we want to print.

**Comment 4: find the text block.** An assistant message keeps its content in the array `message.message.content`. Search it for the entry whose `type` is `'text'`, and confirm that one was found before reading it.

The revised script addresses all four comments:

```typescript
import { query } from '@anthropic-ai/claude-agent-sdk';

const q = query({
  prompt: 'Describe the files in this folder',
  options: { model: "sonnet" }
});

for await (const message of q) {
  if (message.type === 'assistant' && message.message) {
    const textContent = message.message.content.find((c: any) => c.type === 'text');
    if (textContent && 'text' in textContent) {
      console.log(textContent.text);
    }
  }
}
```